**`items.auth.environment_variable`**

`items.auth.environment_variable` is a read-only nested attribute of the `anthropic_beta_vault_credentials` data source, which lists a vault's credentials in the public beta Anthropic Terraform provider. It has three attributes. `secret_name` is a String giving the name of the environment variable. `injection_location` describes where in the outbound request the secret value is substituted. `networking` describes the outbound hosts on which the secret value is substituted.

```text
items.auth.environment_variable.secret_name
items.auth.environment_variable.injection_location
items.auth.environment_variable.networking
```